**Granting or revoking a Claude Enterprise feature from the identity provider**

To give someone a feature in Claude Enterprise, put them in the identity provider group whose synced counterpart holds the relevant custom role; to take it away, remove them from that group. Neither change lands until the next sync runs, and clicking "SCIM sync" in the Groups section forces one immediately. The person's role must be "Custom" for the custom role to count. This workflow depends on SCIM directory sync between the identity provider and Claude.